Don't begin with configuration files when you restore service after an MCP tunnel compromise in Claude Enterprise. Picking files comes second, and running the Docker Compose setup or the Helm setup comes third. Ahead of both is a question about infrastructure: could the cluster or host be compromised? If so, rebuilding or replacing it is the first step toward the new tunnel.